**After stopping an MCP tunnel install, do I revoke its connect token myself? Another cluster uses the same token, if that matters.**

It matters, and revoking is an Owner's job. When one install of a Claude Enterprise MCP tunnel stack is removed, an Owner (Owner or Primary Owner) finds two kinds of token by name on the tunnel's page and revokes them: the install's own connect token and any setup token that it got.

A shared connect token is the exception. Since another install uses yours, keep it through the removal. After the last step, which deletes the departing install's credentials, replace the connect token on the other install. Giving each install its own connect token lets you revoke one while the others stay connected.